**Storing a user's git credential for a `"userGit"` marketplace**

With `credentialKind` set to `"userGit"`, Claude Desktop on 3P fetches a plugin marketplace using the credential that each user's git credential helper provides. Having the user sign in from their own terminal gets the helper to store one:

```
git ls-remote <repository URL>
```

After the sign-in is complete, the user clicks **Retry** in the **Plugins** page banner. These steps resolve the error shown when the helper supplies nothing for the repository's host: "host git credential helper returned no credential".